**My mental model: overriding `model` for one Claude Managed Agents session merges with the agent's settings, so anything I leave out is kept. True?**

False for two settings. In the Managed Agents beta, a `model` override inside `agent_with_overrides` (the `agent` form for session-local changes) inherits neither `effort` nor `inference_geo` from the agent. Take this override:

```json
{
  "type": "agent_with_overrides",
  "id": "agent_abc123",
  "model": { "id": "claude-opus-5-6" }
}
```

With no `effort`, the session runs at the default effort level of `claude-opus-5-6`, whatever the agent specified. With no `inference_geo`, the agent's pin is cleared for that session. Each value is applied when it appears inside the `model` override, so repeat the agent's `effort` and `inference_geo` there if the session should keep them.